Two quick questions come first when a Claude API loop pays to cache nearly its entire history on each call. Is thinking enabled on a model that strips prior-turn thinking blocks? Does a single turn append more than 20 positions, overrunning the 20-block lookback window? The model and the turn shape answer these, while payload diffs and cache diagnostics show nothing for either. If both answers are no, suspect a prefix rewritten upstream of the breakpoint. The signal in all cases is `cache_creation_input_tokens` near full conversation size on every request.